A client service manager sees that the risk tool lists nothing for a family whose accounts have synced from the custodian for years. She worries the household has gone missing.

It hasn't. In the `/pre-meeting` skill of Anthropic's Claude for Financial Advisors plugin, the portfolio analytics (from BlackRock Advisor Center, for example) read a saved portfolio. The advisor may already have one, their own or from an earlier prep, so Claude is told to list the advisor's saved portfolios and saved households before creating anything. The two kinds stay distinct when reported, and a portfolio whose name contains "Household" is still a portfolio.

Both lists show saved objects only, and accounts synced from the custodian never appear in them. An empty result means nothing has been saved for this household, not that the household is unknown.